**My build was in progress when threshold compaction fired. How do I deliver its result afterward?**

Send it as usual, but keep the messages from before the `compaction` block. With async tools on the Claude Messages API, a call counts as still running at the block when its latest result before the block has `status: "running"`. That describes your build.

As long as the earlier messages remain, the call accepts its later results normally, whether or not the block contains a summary. Remove them, and a request containing a later result of that call returns a 400 error. Keep them even after the build ends. You can drop them only at a later `compaction` block that has a summary and no call running at it. This applies to the `compact_20260112` edit.